**I can get images into Claude requests already. Where do I learn to get good results when pulling fields out of forms or reading graphs?**

Start with the multimodal recipe in the Claude cookbook: https://platform.claude.com/cookbook/multimodal-getting-started-with-vision. It collects tips and best-practice techniques for vision, Claude's image understanding feature, and the tasks it addresses include both of yours: interpreting charts and extracting content from forms. If you later need the request format itself, the Messages API reference at https://platform.claude.com/docs/en/api/messages/create has example calls that involve images. Whichever techniques you adopt, send clear images with legible text, and review what Claude extracts before relying on it for anything high-stakes.